**`requires_action` is the wrong trigger for run-thread tools**

`requires_action` on a `session.status_idle` event means that no thread in a Claude Managed Agents session (beta) is working and one is waiting on your client. During a dynamic workflow run, that condition isn't met while the run's other threads are busy: the session stays `running` and no `session.status_idle` is sent. A client that handles tool calls only after this idle leaves the waiting thread unanswered. Handle the call when its tool-use event arrives: `agent.tool_use`, `agent.mcp_tool_use`, or `agent.custom_tool_use`.